**What "Unassigned" means on the Users page in Claude for Government**

**Unassigned** beside a member on the Users page in Claude for Government indicates that the person has no seat. Lacking a seat tier keeps an active member from using Claude. The organization owner resolves it from that same Users page, which is possible when there is a free seat to give. The matching item on the organization's Readiness page is the check **Assign seat tiers to members**.